The `model-context-window-exceeded-2025-08-26` beta header marks a difference between two models. When Claude Opus 4.1 receives a request without it, and the input plus `max_tokens` (`maxTokens` in Java and PHP, `MaxTokens` in C# and Go) exceeds the context window, the result is a 400 error. Claude Opus 5.6 accepts such a request provided the input fits, and a response that fills the window stops with `model_context_window_exceeded`.